**Overnight home care operations before and after Zingage: a comparison**

Anthropic's case study on Zingage, an AI agent platform for home care agencies that runs on Claude, contrasts how agencies handled nights before and after adopting it. EMR stands for electronic medical record, and a call-out is a caregiver's notice that they cannot work a shift.

| Situation | Before Zingage | With Zingage |
|---|---|---|
| Caregiver calls out | A manager woke up, checked the EMR by hand for replacements, called ten caregivers one by one, got seven voicemails, and documented it all for Medicaid compliance | Under 40 minutes from call-out to confirmed replacement |
| Resolving an issue | 20–30 minutes of manual coordination | Under 5 minutes on average |
| After-hours staffing cost | Five-person on-call rotations costing $300K or more per year, according to CEO Victor Hunt | At one Enterprise Medicaid agency, an 82% cut in after-hours labor costs with 98% shift coverage, replacing a $300K-per-year rotation |
| Client calls overnight | The call sat in voicemail until morning | In one case, Zingage answered, staffed the request, and wrote the shift into the EMR |

The last row refers to an owner who had recently lost her Director of Operations. She arrived one morning to find an overnight shift that nobody on her team had added. Zingage had found a qualified caregiver and confirmed availability, which put twelve new billable hours on the schedule without waking her.

Two other burdens marked the earlier period. No-call, no-shows often went undetected until a client's family phoned to ask where the caregiver was. Already-strained staff also had to record every interaction, schedule change, and incident correctly in the EMR for audit readiness and fraud prevention.